**Getting a block change to a device sooner**

Changes to the **Block other accounts after a member signs in** switch or the **Allowed organizations** list, both in the Enterprise Admin Console, can be delivered to a device sooner. When a user is signed in to the organization on that device, ask the user to quit Claude Desktop and open it again. Closing the app's window isn't enough. This method applies only to a user signed in to the organization, because a device with a blocked account signed in doesn't get the change.